Each semester, a university's media technician sets up a video channel per course, renames a few and removes last year's. He is scripting this against Zoom Video Management and needs the permission string for each step. The granular OAuth scopes reference in the partner-built Zoom plugin's oauth skill (anthropics/knowledge-work-plugins) lists one scope per channel endpoint:

```
Create a channel      video_mgmt:write:channel
Get channel details   video_mgmt:read:channel
List channels         video_mgmt:read:list_channels
Update channel        video_mgmt:update:channel
Delete channel        video_mgmt:delete:channel
```

Each of the five is also listed with an `:admin` suffix, such as `video_mgmt:delete:channel:admin`. Two details are easy to get wrong. Creating a channel uses the verb `write`, while changing an existing one uses `update`. Listing channels has its own plural name, `list_channels`, separate from the singular `channel` used to fetch one channel's details.